**Q: Effort level "is not supported when thinking is disabled on this model." What are my options? Claude Haiku 5.5.**

There are two, and the choice depends on which setting matters more to you. The Claude API returns this 400 when `xhigh` or `max` effort is paired with thinking off, on Claude Haiku 5.5, Claude Opus 5 or Claude Sonnet 5.5.

To keep thinking off, bring `output_config.effort` down to `high`:

```json
"thinking": {"type": "disabled"},
"output_config": {"effort": "high"}
```

Otherwise, switch to adaptive thinking, which is what the message means by "enable thinking". Either delete the `thinking` parameter or send:

```json
"thinking": {"type": "adaptive"}
```

On Claude Sonnet 5.5, the first option uses `"between_tools"` in place of `"disabled"`.